# Decisions to make before adding Sentry to Claude Tag

Four questions shape a Sentry connector for Claude Tag. Answer them before you open the connect form.

**Which kind of Sentry token?** Choose an internal-integration token over a user auth token. The internal-integration token keeps access from being tied to any one person, which fits the way the connector operates: Claude connects to Sentry with its own credential rather than someone else's. You create this token in Sentry under Settings → Developer Settings → Internal Integrations.

**Which projects?** The token's scope is set in Sentry. Limit it to the projects that Claude should read.

**Which hostname?** The connect form has an **Allowed websites** field and a **Claude's auth token** field, where the API key from Sentry goes. The right website value depends on where Sentry runs.

| Where Sentry runs | Allowed websites value |
| :- | :- |
| At `sentry.io` | `sentry.io`, which is already preset |
| Self-hosted | Your own hostname in place of `sentry.io` |

**Everywhere, or only some channels?** If this is the first credential you add for Sentry from the **Claude's connectors** tab, saving it turns it on across every workspace and channel right away. That suits an organization that wants Claude to pull Sentry errors wherever an incident thread starts. If you want it to reach fewer places, work out where the new connector applies before you save it, because the broad default takes effect as soon as the save completes.